The developer of a piano-practice feedback app is writing an internal glossary and has a single entry, "being phased out", for any Claude model past its prime. A teammate asks whether that entry always comes with a deadline.

It doesn't, because Anthropic's model lifecycle has two separate states here. **Legacy** describes a model that will no longer receive updates and might be deprecated in the future. **Deprecated** describes a model that still functions but is no longer recommended, and this is the state in which Anthropic provides a recommended replacement and assigns a retirement date.

The glossary therefore needs two entries. The Legacy entry records that updates have stopped and that deprecation is a possibility. The Deprecated entry records the replacement and the retirement date, and notes that all usage should move to that replacement or another active model before the date.